# Questions and answers: when you step away from Claude Code

**What should I do while I'm still at the keyboard?**
Watch the first minute of the session and press `Esc` as soon as Claude drifts from what you meant. Setup cannot substitute for stepping in at that moment.

**I'm stopping for the day and will continue tomorrow. How do I find the session again?**
Name it from inside the session:

```text
/rename oauth-migration
```

Later, `claude --resume oauth-migration` in your shell picks it back up, which suits work that spans several days. To reopen whichever session was most recent, run `claude --continue`.

**What changes if Claude keeps working while I'm gone?**
Nobody is there to correct it. When you are watching, a gap in Claude's context shows up within a message or two and you fill it. In a run started before bed, you may learn the next morning that the whole night's work rested on a wrong assumption.

**How do I reduce that risk?**
Tell the run what done looks like, using a goal condition, a spec file or a failing test that has to turn green. Then give it a way to check itself: the test suite, some kind of review step, or a `Stop` hook (a hook is an instruction that Claude Code applies rather than leaving it to the model).

**Where should the finished work end up?**
Decide that before the run starts. A PR, a comment or a summary all serve.

**Can the run merge or deploy on its own?**
Keep a person in that step. Someone should approve the merge, the deploy and anything else that can't be taken back.